At 75% of an org-level spend limit, and again at 90%, admins get a notification. The purpose of these two warnings is to leave enough time to lift the cap so that no one is blocked in the middle of a task. Anthropic introduced them for Claude Enterprise on July 2, 2026 under the name spend-threshold alerts.